Inference geo and workspace geo are the two controls that make up data residency on Claude Platform. They answer different questions. Inference geo concerns processing, namely the location where model inference runs. Workspace geo concerns storage, namely the location where data is kept at rest. Together they cover where Claude computes and where data is stored.